`passed` and `failed`, two `rating` values in the Compliance API's Security posture response, are both broader than their names suggest. The `passed` rating takes in every control with an accepted risk in effect; those entries have `status` `failed_check_accepted_risk` or `attested_accepted_risk`. The `failed` rating takes in controls that someone attested as Failed (`control_failed`). It also covers an automatic check that fails while a Completed attestation is in effect, a case that the Security posture page displays as Passed.